Learning which facts help an AI agent, and letting the remaining facts fade, is the behavior that Mnemoverse claims for its hosted persistent memory. The description is the developer's own wording, published on its plugin listing in the Claude marketplace on claude.com. Mnemoverse offers this memory for AI agents under the name MCP Memory.